**Q: I just created my very first Cowork project and Claude messaged me before I typed a word. What decides what it says?**

If your organization deploys Claude Desktop with its own model provider and has turned on the project coordinator, Claude writes first in your first project's chat, unless you write before it does. Its message depends on what the project holds. With a goal, files from your computer, or a linked folder, Claude reads the files and then suggests up to four pieces of work or asks what it needs to know. If the project still has only a name a few seconds later, Claude asks what you'd like to start with.